An agronomist asks Claude for slides on crop yields: bars with a trend drawn through them, uncertainty ranges, and a flow diagram of where irrigation water goes. She wonders whether these will arrive as pasted pictures.

The `pptx` skill in Anthropic's anthropics/skills repository tells Claude to keep charts native, using the `pptxgenjs` call `addChart()` for everything PowerPoint can chart. A combo chart is made by passing an array of `{type, data, options}`. Some PowerPoint-native features, such as trendlines and error bars, aren't exposed by the library. For those, the skill says to compute the extra series or post-process the generated OOXML (the deck's XML), and not to fall back to a rendered image. Only chart types with no native PowerPoint form (Sankey, network, chord) go in as images, so a Sankey water diagram would be a picture.